Two colleagues each wrote half of the same content box, and the presentation specialist merging their work can see the seam where one stopped and the other began. According to the formatting standards in the pitch-deck skill of the Pitch Agent plugin, from Anthropic's anthropics/financial-services repository, all bullets within a box or section should have identical formatting. That covers five things: the same bullet symbol throughout the box, the same indent level for all primary bullets, the same bullet size, the same spacing between bullet and text, and the same font size for all bullet text at the same level. The symbol rule has one exception, which is when bullets are intentionally differentiated. The specialist goes through the five points and makes the second half match the first.